**`instructions` on the compaction edit**

The `instructions` string is an optional setting of the Claude API's `compact_20260112` edit, the beta server-side compaction feature that summarizes older turns once a conversation crosses a token threshold. It steers what the summary keeps. The string replaces the default summarization prompt; it is not appended to it. Once you supply `instructions`, your text is the summarization prompt in use.